**I keep hearing about what Claude Code can do, but terminals scare me. Is there something similar for organizing my files and writing reports?**

Claude Cowork fits that need. It brings Claude Code's agentic capabilities to a visual interface, so you can hand off complex, multi-step tasks without using a terminal. With Cowork, Claude can access your local files directly, with no manual uploads, and work on long-running tasks such as research synthesis, file organization, and document generation.

Cowork is available in the Claude Desktop app on macOS, Windows, and Linux (beta). You need a paid plan to use it: Pro, Max, Ultra, Team, or Enterprise.